Priya maintains an internal agent for a logistics company, and a teammate who left last month stored several server logins for it in a vault on the Claude API. She has the vault's ID but no record of what is inside it, and she wants an inventory before changing anything.

The Claude API's List Credentials endpoint answers this. It is a beta endpoint that returns the credentials held in one vault, and it is called with the GET method:

```
GET /v1/vaults/{vault_id}/credentials
```

The `vault_id` path parameter is a string that identifies the vault whose credentials should be listed. Priya puts her vault's ID, a value such as `vlt_011CZkZDLs7fYzm1hXNPeRjv`, into that position of the path. Because each call names a single vault, she repeats the request with a different `vault_id` for any other vault she needs to inspect.